**Worked example: a local JSON configuration file for Claude Desktop**

A small team without MDM (device management) runs Claude Desktop v1.30096.1 and configures it with a local JSON file. The team wants history import, a 1M-context default, update checks on releases.claude.com, and authenticated export to its OpenTelemetry collector.

```json
{
  "claudeAiImport": {
    "enabled": true,
    "bannerBehavior": "detect"
  },
  "models": {
    "prefer1mContext": true
  },
  "autoUpdate": {
    "viaUpdatesHost": true
  },
  "otlp": {
    "authMode": "inference-credential"
  }
}
```

The `claudeAiImport` block is valid in a local file because v1.25927.0 (2026-08-04) let `claudeAiImport`, `deploymentDisplayName`, and `deploymentDisplaySubtitle` take values from MDM and from a local configuration file, in addition to a bootstrap server (remote configuration delivery). Its two subfields came in v1.28929.0 (2026-08-11). Setting `enabled` to `true` is necessary, since the default is `false` and both the banner and the import actions remain off otherwise. For `bannerBehavior`, which controls when the import banner appears, the team picked `detect` over `show` and the default `off`.

The `models.prefer1mContext` line is the JSON form of the boolean MDM key `modelPrefer1mContext` ("Default to 1M context"), another addition of v1.28929.0.

The `autoUpdate.viaUpdatesHost` line corresponds to the boolean `updateViaUpdatesHost`, added in v1.26832.0 (2026-08-06), which makes the app check for updates on releases.claude.com.

The `otlp.authMode` line maps to the enum `otlpAuthMode`, which sets collector authentication and accepts `none` or `inference-credential`. Release v1.30096.1 (2026-08-13) added it together with the string key `otlpHeadersHelper`, the OpenTelemetry headers helper script, which would appear in this file as `otlp.headersHelper`.